**`poller` and `worker`: which does what?**

*Autocomplete shows both `poller` and `worker` under `client.beta.environments.work`. For a webhook-triggered self-hosted sandbox in Claude Managed Agents, do I choose one?*

You use both. `poller(...)` claims work items from the environment's queue and yields them. `worker(workdir="/workspace")` returns a worker, and its `handle_item` method services one claimed item without doing any polling. In Python they combine like this:

```python
async for work in client.beta.environments.work.poller(
    environment_id=environment_id,
    environment_key=environment_key,
    block_ms=None,
    reclaim_older_than_ms=2000,
    drain=True,
    auto_stop=False,
):
    await client.beta.environments.work.worker(workdir="/workspace").handle_item(
        work_id=work.id,
        environment_id=environment_id,
        session_id=work.data.id,
        environment_key=environment_key,
        work_secret=work.secret,
    )
```

TypeScript spells the second half `worker({workdir}).handleItem(...)`. Run the loop in the background, never awaited inside the webhook's HTTP handler.